**Q: What is the headline metric for Chain 5 of the claude-for-manufacturing plugin, and which skill owns it?**

The metric is time from escape to alternate-source RFQ issued. An escape means that nonconforming parts reached a customer, and an RFQ is a request for quotation. No single skill owns the number, because the supplier-caused flag contract splits it into two consecutive segments. Detection and investigation runs from `escape_detected_at` to `determination_made_at`. Within it, `ncr-writeup` owns detection and containment, and `root-cause-capa` owns investigation. The sourcing handoff runs from `determination_made_at` to `rfq_issued_at` and is owned by `supplier-quote-request`.